**`tunnel-client` vs. `mcp-proxy`: what does each log tell me on a Claude Enterprise MCP tunnel?**

They cover different parts of the path. The `tunnel-client` log shows whether Anthropic accepted your connect token, which appears as `relay authenticated` lines. The `mcp-proxy` log records TLS handshake failures, such as `tls handshake failed`, and writes a `request completed` line for each finished request, with your MCP server's response in the `status` field.

Between these two logs, a few commands on each install of the tunnel stack show whether a failure comes from the connection, the certificate, or your MCP server. If your tunnel is a research preview tunnel in claude.ai, these checks hold only on release 3.0.0 or later.